**Q: I'm an instructional designer, not a lecturer, and I've been asked to help our department think about AI when we rebuild our syllabi and handouts. Does Anthropic offer training for that sort of work?**

The course that fits is AI Fluency for educators on Claude Academy. Instructional designers are one of its named audiences, alongside faculty and education leaders. It helps these groups apply the 4D AI Fluency framework (delegation, description, discernment, and diligence) in three areas: course design, learning materials, and teaching practice. Rebuilding syllabi is course design, and handouts are learning materials, so your task touches two of the three. You can find it among the "Start here" courses in the Claude for higher education collection.